**Code review skipped — no new changes** is a title of the **Claude Code Review** check run, which Claude Code's Code Review feature shows on a pull request. It says that after your latest push, Code Review kept the result of an earlier review. You can still request a review by commenting on the pull request:

```
@claude review
```